A support operations manager set up her company's tools for Claude once, for the whole Slack workspace, and they work in her internal channels. In the channel shared with an outsourced call center, Claude replies but has none of them.

Claude Tag delivers connectors and repositories through bundles, and in a Slack Connect channel, one shared with another company, the way a bundle was attached decides whether it counts. A bundle inherited from the workspace or from the **Slack** page under **Claude's access > Channels** doesn't apply there. Neither does one attached by a channel rule. The exception is a bundle attached specifically for Slack Connect channels.

She can use such a bundle, or attach one directly to the channel, which applies unless it's set to apply only in channels with guests. Claude can then use its connectors and repositories for the call center's staff as well.